One part of the Domino Data Lab plugin for Claude runs locally, on the user's own computer. The Claude marketplace listing marks this with the words "Runs on your computer", and the component they are attached to is named Domino Server. It comes in the same plugin as other components such as `domino-apps` and `domino-datasets`, slash commands such as `/domino-app-init`, and three specialized agents.